Marta writes long prompts to Claude Code from her terminal and trims them by holding Backspace for seconds at a time. She has used vim for years, so Claude Code's vim editor mode suits her. She turns it on through `/config` → Editor mode and presses `Esc` to enter NORMAL mode, where keys act as commands.

There, `x` deletes a character, `dd` deletes the line, and `D` deletes to the end of the line. `dw`, `de` and `db` delete a word, to the end of a word, or back. For larger cuts, `dj` and `dk` remove the current line plus the one below or above, while `dgg` and `dG` delete from the current line to the first or last line. On the current line, `df,` deletes through the next comma, and `dt,` stops just before it.